`<div class="checklist">` is the outer element of the checklist component in the house artifact style of Anthropic's small-business plugin, the shared look for the HTML pages its skills produce. Its first child is a `<p class="checklist-progress">` line giving the count. After that come `<label>` elements, each wrapping a disabled `<input type="checkbox">`, and completed items also carry `checked`.

```html
<div class="checklist">
  <p class="checklist-progress">3 of 9 done</p>
  <label><input type="checkbox" checked disabled> Bank feed reconciled</label>
  <label><input type="checkbox" disabled> Payroll posted</label>
</div>
```